Security best practices for Claude Cowork and unified Claude are set out in a guide that Claude Academy links for admins, "Claude Cowork and unified Claude security best practices." Admins looking for an overview can read "The unified Claude experience: what admins need to know," while setup and management for an Enterprise organization are handled in a Help Center article. The shared subject of these resources is the new unified Claude experience.